Step 1 of respond mode in the takedown skill (`/ip-legal:takedown --respond`, from Anthropic's claude-for-legal ip-legal plugin) is reading the DMCA notice the user received. Claude is told to extract six things: the sender (entity, signer, address, email), the service provider that gave the notification, the work the sender claims as theirs, the user's content alleged to infringe, the date of the takedown or notice, and whether the notice appears to meet §512(c)(3) on its face. Any missing elements are flagged, because "a defective notice is not a proper notice."